The network engineer at an airline-meal caterer asks for a list of IP addresses to permit before Claude can send traces to the company's collector. The application runs on Claude Platform on AWS.

An allowlist is the wrong control here. On Claude Platform on AWS, the IP addresses that OpenTelemetry span deliveries come from can change, so deliveries should be authenticated with a request header instead. Headers are part of the destination, the configuration that gives the API an OTLP endpoint and a way to authenticate with it. A typical one is `authorization` with the value `Bearer YOUR_OBSERVABILITY_API_KEY`, which the collector checks on each request.

To spot this traffic in access logs, the engineer can filter on the user agent, which every delivery request carries:

```
User-Agent: Claude-Platform
```